In PHP, a tool that the Claude API's tool runner (beta) can execute on its own needs a JSON schema telling Claude what the tool accepts and a closure that performs the work. The schema is written as a nested array along with a name and description. The PHP SDK class that holds both parts together is `BetaRunnableTool` in the `Anthropic\Lib\Tools` namespace, with the array passed as `definition` and the closure as `run`.

```php
$getWeather = new \Anthropic\Lib\Tools\BetaRunnableTool(
    definition: [
        'name' => 'get_weather',
        'description' => 'Get the current weather in a given location.',
        'input_schema' => [
            'type' => 'object',
            'properties' => ['location' => ['type' => 'string']],
            'required' => ['location'],
        ],
    ],
    run: fn (array $input): string => json_encode(['condition' => 'Sunny']),
);
```